A science journalist wonders how far the effect seen in a trial that succeeds might sit from the drug's true effect, and what result range is most likely overall.

The sim_finalize prompt of the Clinical Trial Forecast skill, in the anthropics/life-sciences repository, defines two quantities for this. The winner's-curse gap is the observed effect conditional on success minus the true median effect. The most likely observed outcome band is the central 50% of the observed effect over all simulations, successful or not. Both belong in `summary_stats.json`. The prompt also asks Claude for a figure, `winners_curse.png`, which overlays the distribution of the true effect across all iterations with the observed effect conditional on success. The gap between the two medians is annotated on the plot, so the journalist can read it directly.